**All 5,000 test cases in my Claude batch reuse one grading rubric, and I'm adding prompt caching. Anything batch-specific to think about?**

Think about how long the cache lasts. The Message Batches API processes requests asynchronously, and a batch can take longer than 5 minutes to get through. When the requests share context, as yours do with the rubric, consider the 1-hour cache duration for better cache hit rates. Don't try to prepare the cache with a `max_tokens: 0` pre-warming request inside the batch, because batches reject that value with a validation error and require `max_tokens` of at least `1`.